`partner_mcp_directory_server_id` is optional on the `claude_artifact_sent_to_partner` activity in Anthropic's Compliance API feed (`GET /v1/compliance/activities`), which records a Claude artifact export being sent to a partner application. It holds the tagged ID of the partner's MCP directory listing (the listing's public ID), as reported by the member's Claude app when it sent the file. The value is not independently verified, and it is absent when the app did not report a valid listing ID.